# Better and Worse Ways to Write MCP Steps in a Claude Code Command

Anthropic's plugin-dev toolkit for Claude Code has an mcp-integration skill, and its tool-usage guide describes how commands should work with MCP (Model Context Protocol) tools. Four of its recommendations are compared here with the weaker alternative.

**Fetching data.** The pattern to avoid loops over item IDs and calls `mcp__plugin_api_server__get_item` once for each. The preferred pattern makes one filtered search and then processes all of the results:

```markdown
Steps:
1. Call mcp__plugin_api_server__search with filters:
   - project_id: "123"
   - status: "active"
   - limit: 100
2. Process all results
```

**Reporting a failure.** The guide's poor message passes along a raw code and nothing else: "Error: MCP tool returned 403". Its good message names what went wrong and lists what to check:

```
❌ "Could not create task. Please check:
   1. You're logged into Asana
   2. You have access to workspace 'Engineering'
   3. The project 'Q1 Goals' exists"
```

**Finishing a mixed batch.** A batch of MCP calls can succeed for some items and fail for others, so one overall verdict is not what the guide asks for. Successes and failures are tracked separately. The summary reads like "Successfully processed 8 of 10 items", names the failed items with the reason, and suggests a retry or manual intervention.

**Making the user wait.** Rather than working silently, the command announces the call ("Searching Asana tasks...") and follows with progress ("Found 15 tasks, analyzing..."). A long operation opens with a warning such as "This may take a minute...", proceeds in smaller steps with incremental updates, and ends with a final summary.